**Picking an agent model when Claude runs on Azure hosting**

In a tool loop, the need for reasoning shifts from step to step, so it helps when Claude chooses for itself when to think. A developer building such a loop on the Messages API with Azure hosting has seven models that do so: Claude Haiku 5.5, Claude Sonnet 5, 5.5 and 5.6, and Claude Opus 4.8, 5 and 5.5. That is the full availability of adaptive thinking on Microsoft Foundry (hosted on Azure).